The `scheduling` block in the `runc` RuntimeClass ties self-hosted Claude Managed Agents sandboxes to their reserved Kubernetes nodes, and it must stay in the definition. A RuntimeClass selects the runtime and the nodes for sandbox pods. If this block is removed, sandboxes can run beside your other workloads.

```yaml
scheduling:
  nodeSelector:
    cma.anthropic.com/sandbox-node: "true"
  tolerations:
    - key: cma.anthropic.com/sandbox-node
      operator: Equal
      value: "true"
      effect: NoSchedule
```